The published system prompt for Claude Opus 5 is the one that the model uses on claude.ai and in the Claude apps. Its text is available at https://platform.claude.com/docs/en/release-notes/system-prompts/overview#claude-opus-5, where the `#claude-opus-5` anchor points to this model. The stated scope of the prompt is those two places, claude.ai and the Claude apps. It is a different item from the Claude Opus 5 system card, which deals with safety evaluations and deployment decisions.